**If I connect Rally to my assistant with the Rally MCP plugin, it stays limited to what my own Rally account can see, right?**

That's right, according to the Rally MCP plugin's listing in the Claude marketplace. The listing states that all access through Rally's MCP server respects your existing Rally permissions, and that "your assistant sees only what your account is authorized to view." If your Rally account cannot view a particular study or transcript, the listing's claim means the assistant working through the plugin cannot view it either. The scope of access follows whichever Rally account is in use.